Validate Plugin Marketplace Repository, the Plugins API endpoint that tests whether a marketplace in a public GitHub repository would synchronize into claude.ai, does not refuse a request just because the repository cannot be read. If the repository is missing, is private, or has no such branch or commit, the response is still a validation report, and its `valid` field is `false`. The Plugins API is open to Claude Enterprise organizations only, and not to those with HIPAA readiness enabled.